A Claude Code session that is already running inside a git worktree can move to another existing worktree, but only one located under `.claude/worktrees/` in the session's own repository. Creating a new worktree from there with the tool isn't offered. Subagents whose working directory is pinned, for example through `isolation: worktree`, follow the identical rule. In both situations the `EnterWorktree` tool is reduced to its `path` form.